Before shipping work from a Claude Code session, you often want to look over what has changed in the working tree, Claude's edits up to this point included. That review is the job of `/diff`. A separate skill, `/code-review`, checks the current diff for correctness bugs, whereas `/diff` is the one that lets you see the changes yourself.